**Vocal Remover by MegaScenes: What the Plugin Produces**

Vocal Remover is a plugin in the Claude marketplace, made by MegaScenes. Its input is a song held in the user's MegaScenes library, and its job is to separate that song into parts. There are two kinds of split.

The first kind yields two files. One holds the instrumental, which is the music without the singing, and the other holds the vocals. MegaScenes names four purposes for this pair of files: karaoke, covers, practice and remixes. A person who wants to sing along to a song, for example, would take the instrumental file, while a person building a remix might want the vocals on their own.

The second kind divides the song into six stems. In audio work, a stem is one separated part of a recording, kept apart from the rest of the mix. A six-stem split therefore breaks a song down further than the two-file split does.

The marketplace listing also shows a developer tier for the plugin, and that tier is "Verified". The label is explained in these words: "Verified plugins come from developers whose identity Anthropic has verified." The statement concerns the identity of the developer behind a plugin, which in the case of Vocal Remover is MegaScenes. The listing offers the plugin through an "Add to Claude" button.